**What a low body size limit does to Inference hooks checks**

Many web servers default to request limits well below the 64 MiB that an Inference hooks frame can reach. If a Claude Enterprise organization's AI security server answers an oversize file frame (the upload request in the beta file checks) with HTTP `413`, that isn't a deny. With failure handling set to **Allow the request**, the upload goes through with no inspection. The damage can spread: except in shadow mode, each rejection counts toward the circuit breaker, and tripping it halts prompt checks as well. Anthropic classes every such rejection as a webhook failure.